**`ServerToolsCapability` (Claude Models API)**

`ServerToolsCapability` is the Claude Models API object that describes web search and code execution tool support. It has a `supported` boolean and one entry per tool, `code_execution` and `web_search`. Both entries are `CapabilitySupport` objects, which hold a single `supported` boolean. An entry is true when the model supports at least one version of that tool, not necessarily every version.

```
ServerToolsCapability object
  code_execution: CapabilitySupport
  supported: boolean
  web_search: CapabilitySupport
```